Francisco Castro, VP of Engineering at the AI creative platform Magnific, explained why the company built its agent on Claude: "The latest shift is from tools to agents. That needs a strong reasoning and tool-use model at the centre, and that's where Claude came in." Earlier orchestrators had slipped on the brand constraints that enterprise customers set for every asset. According to Castro, "newer Claude models changed that with reliable tool use over long sessions and much stronger instruction following."